For a language-tutoring app, a Java developer needs two things from every Claude request: the response headers for her records and the reply itself for the student. Her workaround sends each request twice, once for each need. A single call with the Anthropic Java SDK covers both. Prefixing the call with `withRawResponse()` returns an `HttpResponseFor<Message>`, a raw response that exposes HTTP details. That object can still be deserialized into a Java class by calling `parse()`.

```java
HttpResponseFor<Message> message = client.messages().withRawResponse().create(params);

Headers headers = message.headers();

Message parsedMessage = message.parse();
```

In this code, `client` is an `AnthropicClient` and `params` is a `MessageCreateParams` object. The variable `parsedMessage` is an instance of `com.anthropic.models.messages.Message`, so the typed reply and the headers come from the same request, and she can delete the duplicate call.